**Q: Just checking my understanding: if a breakdown diagnosis and an MES downtime row describe the same stop, morning-plant-pulse counts it once rather than twice?**

Right. The morning-plant-pulse skill in Claude for Manufacturing matches diagnosis records to an MES (manufacturing execution system) downtime row on asset plus start time. Matched records appear in `matched_to_mes_row` under the `diagnoses` key of `pulse_model.json`, and the stoppage is counted once.

Safety status decides where other records go. Records in `safety_flagged` lead the page. Records in `blocked_safety_unknown` form the first list and stay outside every figure and ranking. A record whose flag is true or false is already in the rankings, as its own row or on the MES row it matched.